**Checklist before setting up App Attest with Claude**

*I'm a contractor on someone else's iOS app. What access and details should I ask for before starting on App Attest?*

Two things come from the client. You need their Apple Developer Team ID, and the setup requires the admin role in their Claude Console organization, so either get that role or have an admin register the app.

The third piece is in Xcode: select the app target, open **Signing & Capabilities**, and add the **App Attest** capability. This applies to Claude for Foundation Models, the beta Swift package that needs Xcode 27 (beta) and iOS, macOS, visionOS or watchOS 27. App Attest is Apple's service for proving that an installation is a genuine build, and testing it takes a physical device.